Approval, the choice among options, and the act of sending all stay with people when a contract issue is escalated through Anthropic's commercial-legal plugin. The approver picks the option, even though the draft carries a recommendation, and the lawyer reads the message and then sends it. Routing the issue and drafting the message are the jobs left to escalation-flagger, the skill that handles this in the claude-for-legal repository.